**Which request id carries the final result in MCP's input flow**

After a Model Context Protocol (MCP) server asks for additional input, the finished result arrives on the second request, not the first. The example in the 2026-07-28 specification opens with a client request using id 1. Having gathered the input, the client sends another request with id 2 that contains the same request params plus the requested input, and the server's result answers id 2. Resending the original params in a fresh request is the retry step of Multi Round-Trip Requests (MRTR).